Downtime on the morning-plant-pulse dashboard, in Anthropic's Claude for Manufacturing plugin, is ranked in two ways: by minutes and by frequency, with both rankings shown. The `Other` share never enters a ranking and is stated as a finding of its own. Priced losses follow downtime on the Today panel. That part names the rate source used for pricing and lists every quantity left unpriced, each with its reason.